**Shrinking a long conversation into a summary**

Owen runs a tabletop-game companion in which sessions stretch over hundreds of turns. His workaround is to delete the oldest messages, and players complain that earlier plot points vanish.

The Claude API's beta `compaction` parameter addresses this. Setting it on `POST /v1/messages` turns the call into a compaction request. The conversation in `messages` is summarized, and the response holds only the resulting `compaction` block, with `stop_reason` set to `"compaction"`.

Owen's flow has three steps:

1. Send the conversation to `POST /v1/messages` with `compaction` set.
2. Save the returned `compaction` block.
3. In later requests, send that block first in `messages`, in place of the messages it summarizes.

One restriction applies: `compaction` cannot be combined with `context_management`, the parameter that controls how Claude manages context across multiple requests.